**Which builds do I download when preinstalling Claude Desktop's SSH programs? We have a mix of x86, ARM and musl Linux hosts.**

Run `uname -m` and `ldd --version` on a host, and pick from what they print.

The remote server, which Claude Desktop runs on the host for SSH remote sessions, has two choices: `linux-amd64`, or `linux-arm64` where `uname -m` prints `aarch64`. The C library makes no difference for it, because glibc and musl hosts take the same build.

Claude Code depends on both results. Use `linux-x64`, or `linux-arm64` on aarch64. Where `ldd --version` names musl, use `linux-x64-musl` or `linux-arm64-musl` instead. An aarch64 host with musl, for example, gets these values for the download commands:

```bash
HELPER_BUILD=linux-arm64
CODE_BUILD=linux-arm64-musl
```